# Skills compared with memory in Warp's agent design

The Warp team, whose self-improving agents run on the Claude Platform, warns against conflating skills with memory. Skills are file-based encodings of knowledge that keep instructions out of the raw prompt. The team draws the distinction this way:

| | Skills | Memory |
|---|---|---|
| Character | Procedural and stable: "how to do X," run-agnostic | Never stops changing |
| How it changes | Deliberately | Auto-written by the agent at inference time |

Warp's update process shows what deliberate change looks like for a skill. An improver agent, which observes human feedback on a schedule, proposes edits to the base skill that a working agent uses. The update consists entirely of a skill file, so it travels through the normal code-review workflow. When Warp's improver revised the issue triage skill, its PR included a description that explained which feedback signals had prompted the change and what the change altered.

A person then decides. A human reviews the PR, approves it and merges it, after which the triage skill's next run inherits what was learned. This closing step completes the loop and keeps control over real changes with a person.

Michael Segner's article "How Warp builds self-improving agents on Claude" makes a general claim for this skill-based loop. It holds that any agent, no matter its task, gets better over time if a loop is built into it from the start to capture human feedback signals and turn them into skill updates. In the article's view, this expands agents from one-off helpers into capable systems that compound across an organization.